**Incident write-up: an activity report built on the Compliance API lost its names**

*Symptom.* A nightly job turns the Compliance API Activity Feed, a record of activities and the actors behind them, into a spreadsheet. In late September 2026 its name column went blank, and a few days later its count of memory activities per user looked lower than expected.

*Cause of the blank names.* On September 24, 2026, the Activity Feed stopped returning file names, project document names, and artifact titles. The `filename` and `title` fields on file, project document, and artifact activities became always empty or omitted. Re-exporting older periods did not help, because the change also covered activities recorded before that date.

*Fix.* The job keeps the ID on each activity and looks up the name or title from it, which takes a Compliance Access Key with the `read:compliance_user_data` scope.

*Cause of the shifted counts.* From September 28, 2026, memory activities produced by Anthropic's bulk migration off the legacy memory experience were recorded with a `system_actor` whose `service` is `memory-migration`. Such activities had previously carried a `user_actor` for the user who owns the memory.

*Fix.* The job reports those rows separately. It also notes that migration activities recorded before the change were not relabeled, so they still appear under the memory's owner.

*Checked and ruled out.* A third Compliance API change also dated from September 24, 2026: the local session endpoints left beta for Claude for Microsoft 365 sessions in Excel, PowerPoint, Word, and Outlook, identified by `product_surface` values beginning with `office_agents`. That change concerned session endpoints, which this job does not call.